On a film production's shared drive, a folder fills with call sheets named `output1`, `output2` and so on, because the Python script that fetches Claude's documents invents its own names and guesses the extensions.

The Files API already knows what each file is called. When an Agent Skill (a packaged set of instructions and scripts run by the code execution tool) creates a document through the Claude Messages API, the response supplies a `file_id`. Two Python SDK calls use it: `client.files.retrieve_metadata` returns details including `filename`, and `client.files.download` returns the content. The downloaded object's `write_to_file` method puts it on disk:

```python
file_metadata = client.files.retrieve_metadata(file_id=file_id)
file_content = client.files.download(file_id=file_id)
file_content.write_to_file(file_metadata.filename)
```

If one response produced several call sheets, the script repeats these three lines for every `file_id` it extracted from the code-execution tool result blocks.